`aws-external-anthropic` is the SigV4 (AWS Signature Version 4) service name for signing a Create External Key request on Claude Platform on AWS. Create External Key is the beta Claude API endpoint that creates an external key config for the caller's organization. The string appears twice in the curl command: as the first label of the hostname `aws-external-anthropic.$AWS_REGION.api.aws`, and as the last segment of the `--aws-sigv4` value, after the region.

```bash
--aws-sigv4 "aws:amz:$AWS_REGION:aws-external-anthropic"
```